Halfway through setup, a quality engineer is asked where the plant keeps each part's revision letter. He doesn't know, and the person who does is on leave. He wonders whether that line can simply be dropped from the profile for now.

It cannot. In the plant profile of the Claude for Manufacturing plugin, an ERP scope line that has no answer yet says **not set** and goes on the gaps list, the list of things still missing. The `onboarding` skill's reference file `erp-scope.md` says such a line is never omitted, and gives the reason: an omitted line reads as "nothing to configure."

His profile therefore keeps the line in place:

```markdown
- **Part revision:** not set
```

The question stays on the gaps list until someone supplies the answer.